**What a Manual mode session tells the provider**

A Manual mode session in the Claude tab of Claude Desktop on 3P with Microsoft Foundry describes itself to the inference provider. From version 19.39161.1 onward, such a session asks the provider to review Claude's shell commands and sub-agents, and each of its requests carries a description of the session. The description includes details such as folder paths and a user name.